A marketplace engineer's first loader embeds one product description, stores it, and repeats, more than ten thousand times. She would like to handle the descriptions in groups.

The Claude Cookbook's February 2024 Python notebook "Retrieval-augmented generation using Pinecone" works in batches of 100. The `batch_size` variable controls how many embeddings are created with Voyage AI and inserted into the Pinecone index at once. The slicing and embedding look like this:

```python
from tqdm.auto import tqdm

descriptions = df["text"].tolist()
batch_size = 100

for i in tqdm(range(0, len(descriptions), batch_size)):
    i_end = min(len(descriptions), i + batch_size)
    descriptions_batch = descriptions[i:i_end]
    res = vo.embed(descriptions_batch, model="voyage-2", input_type="document")
```

Here `df` is the DataFrame of products and `vo` is a `voyageai.Client`. Stored descriptions are embedded with `input_type="document"`. The full loop also retries failed embed calls and upserts each batch into Pinecone before starting the next.